**Where does budget_tokens go with adaptive thinking?**

*My existing code sets `budget_tokens` for extended thinking. What value should I carry over when I switch to adaptive?*

None. Adaptive thinking takes no `budget_tokens`, because it has no fixed thinking budget. Claude determines on each request whether to think and for how long. Code that sets a budget has to be migrated from extended thinking. In the Python SDK, an adaptive request looks like this:

```python
client = anthropic.Anthropic()

response = client.messages.create(
    model="claude-opus-5-6",
    max_tokens=16000,
    thinking={"type": "adaptive"},
    messages=[{"role": "user", "content": "What causes month-end date bugs?"}],
)
```

To influence the amount of reasoning without a budget, set the effort level first, since it's the main control. Add prompt guidance if the level alone doesn't fit.